**Request IDs switch type between two upgrades**

Aisha logs every request that reaches her app's tool server and matches requests to replies by ID. After one upgrade the IDs arrived as text, so she patched her logger. After the next, they were numbers again.

Both changes came from the Claude Agent SDK for TypeScript. Requests to an SDK MCP server carry a JSON-RPC `id`. Version 0.3.326 changed that `id` from a number to a string, and version 0.3.327 changed it back from a string to a number. Aisha's logger should expect a string on 0.3.326 and a number on 0.3.327.

Version 0.3.327 also reverted a fix from 0.3.326. That fix had addressed a tool result from an SDK MCP server being lost, or delivered to another call, after a reconnect. Aisha shouldn't count on that fix when she runs 0.3.327.